**`user.custom_tool_result` and event order**

`user.custom_tool_result` answers a custom tool call in Claude Managed Agents (beta), but in a session with async tools it need not directly follow the call's event. The agent keeps working while calls run, so the stream can look like this, with `E1` as the ID of the call's event:

```text
agent.custom_tool_use      E1, deploy
user.message               "While that runs, draft the release note."
agent.message              the draft
user.custom_tool_result    E1
```

Pair the result with its call through that ID and ignore position.